A graduate student is writing about how AI agents get permissions in shared workspaces. She wants to cite Anthropic's explanation of why Claude uses its own accounts in team Slack channels, and she needs the author's name and role.

The piece is "Agent identity in Claude Tag: a new access model for autonomous, team-wide AI," published on claude.com. Its author is Noah Zweben, whom the article identifies as a member of technical staff on the Claude Code team.

Zweben's article explains agent identity, the model in which an admin sets up accounts for Claude and ties them to the workspace. It covers how permissions move from per-user to per-channel, how direct messages differ by running on users' individual claude.ai accounts, and which security additions Anthropic planned. She can cite it by that title, crediting Noah Zweben, at https://claude.com/resources/articles/agent-identity-access-model.